If no token figure appears next to the spinner in Claude Code, there are three explanations: output hasn't started arriving yet, the row lacks the width to fit the figure, or screen reader mode is on. If the figure resets, either a new turn began or Claude Code compacted the conversation. These are the display rules of the spinner token count, which tracks the output of one turn.